# Troubleshooting Claude Code: `/mcp` shows `No MCP servers`

**Symptom.** You configured an MCP (Model Context Protocol) server to give Claude Code more tools, but the `/mcp` panel shows `No MCP servers`. Claude Code found no servers for the current directory.

**Where to look first.** Server status is available in two places: `/mcp` inside a session and `claude mcp list` in your shell. For a server that is listed but not connected, the `/mcp` panel also lets you reconnect or authenticate without leaving the session.

**Cause 1: the server was added from another project.** By default, `claude mcp add` uses local scope, which ties the server to the project where you ran it. That means the repository root, or the exact directory if you were not in a git repository. Add the server again from the current project, or add it with `--scope user` so that it is not tied to any project.

**Cause 2: the configuration is at a path Claude Code does not read.** The correct files are `~/.claude.json` and `<project>/.mcp.json`. Paths such as these are not read:

- `~/.claude/.mcp.json`
- `~/.claude/config/mcp.json`
- `~/.claude/mcp.json`
- `%APPDATA%\Claude\mcp.json`

For a user-scoped server, run `claude mcp add --scope user`, which writes to the `mcpServers` key in `~/.claude.json`. For a project-scoped server, edit `.mcp.json` at the project root.

**Cause 3: an entry in `.mcp.json` is malformed.** Claude Code skips the bad entry while still loading the others. Run this from your shell:

```bash
claude mcp list
```

The output includes a parse warning naming the field at fault.